`active_config` is the file that names the active profile on disk, and `default` is the active profile otherwise. For the Python v2 and TypeScript v1 Anthropic SDKs, that profile is the last credential source checked when code passes none, behind the workload identity federation variables. TypeScript v0 put it ahead of those variables. Python v1 also did so when `ANTHROPIC_CONFIG_DIR` was set or an `active_config` file existed. In Python v2, set `ANTHROPIC_PROFILE` to go on using that profile.